**Beta and version values for updating a vault**

*I know vaults are a beta feature of the Claude API. What should I put in the beta and version headers when I edit one?*

Example requests to the Update a Vault endpoint (`POST /v1/vaults/{vault_id}`) use this pair:

```
anthropic-beta: managed-agents-2026-04-01
anthropic-version: 2026-10-21
```

The first value names the Managed Agents beta, which vaults belong to; a vault stores credentials that agents use during sessions. The second goes in the version header. The same two values appear in the examples for the Claude API at `api.anthropic.com`, for Claude Platform on AWS, and for Google Cloud (Anthropic managed). Both headers are marked optional on this endpoint.